`voyage-3.5` is the previous generation of `voyage-4`, and `voyage-3.5-lite` is the previous generation of `voyage-4-lite`. Two more older text embedding models from Voyage AI by MongoDB follow the same pattern: `voyage-3-large` came before `voyage-4-large`, and `voyage-code-3` came before `voyage-code-4`. All four previous-generation models have a 32,000-token context length and embedding dimensions of 1024 (default), 256, 512, or 2048. Each model's lifecycle status and recommended replacement are listed in the MongoDB documentation.